**My script pipes `claude mcp list` into another command. It used to connect to the servers in `.mcp.json`, but some of them just say "Pending approval". What changed?**

Claude Code 2.1.154, released May 28, 2026, changed how `claude mcp list` and `claude mcp get` treated unapproved servers. Earlier, when their output was piped, these commands auto-approved the servers defined in `.mcp.json` and connected to them. From 2.1.154 they showed each unapproved server with this status instead:

```
⏸ Pending approval
```

The servers carrying that label are ones that have not been approved yet. Your script was relying on the old auto-approval, and piping the output stopped being a way to approve or connect to them.